**I think I need more than SDK logs when I report a Zoom Video SDK bug in a web app. Correct?**

Correct. The last step of the Video SDK triage intake, a reference in the Zoom plugin for Claude, asks for two things regardless of platform: minimal reproduction steps and SDK logs. For the logs, it points to `general/references/sdk-logs-troubleshooting.md`.

Web issues need additional details. The intake asks for the browser, the operating system and any console errors. It also asks whether SAB/crossOriginIsolated is configured, though only if that is relevant to the problem. A complete web report therefore has repro steps, SDK logs, browser, OS and console errors, with the SAB/crossOriginIsolated status added when it applies.